An IT administrator, Mei, keeps an inventory of every tool that her colleagues' add-ons bring into Claude. A coworker has asked for cryptocurrency market data, so she copies down the tool list of the CoinMarketCap plugin and notices two entries that look unlike the rest.

Those two are the first entries on the CoinMarketCap listing in the Claude marketplace:

```
execute_skill
find_skill
```

Other tools in the list carry market terms in their names, as `get_crypto_quotes_latest` and `daily_market_overview` do. `find_skill` and `execute_skill` refer to a skill and name no coin, market or event. Both are part of the CoinMarketCap plugin's published tool list, so Mei's inventory should include them. The listing shows them by name only, and she can record them exactly as written, in lowercase with an underscore.